An IT consultant looks after several clients, each with a different web gateway. All of them want only company Claude accounts usable in the office, and he fears having to buy new equipment for some.

Tenant Restrictions, available to Enterprise plans and Console organizations, rely on a proxy injecting the `anthropic-allowed-org-ids` header, and many platforms are supported. On Cato Networks he uses a Tenant Restriction policy. Cloudflare Zero Trust / Gateway takes an HTTP policy that adds custom request headers. Island offers header injection in Island Enterprise Browser, Island Extension and Secure Web Gateway. Netskope uses Header Insertion rules, Palo Alto Prisma Access uses SaaS App Management, and Zscaler ZIA uses Cloud App Control policies. A client on none of these can use a generic HTTPS proxy with header injection capability. The rule requires TLS inspection.